The Congress.gov API is a JSON API at `https://api.congress.gov/v3/bill` that covers federal bills, laws and committee reports. It requires a free key, available from api.congress.gov/sign-up. Congress.gov also publishes pre-built RSS at congress.gov/rss, but those feeds are narrower: bills presented to the President, most-viewed bills and floor activity. These details come from the Regulatory Source Catalog, verified as of May 2026, which supports the reg-feed-watcher skill in Anthropic's regulatory-legal plugin.